An engineering manager at a logistics startup replaced one AI agent with a team of four, and the token count for the same jobs went up sharply. She wants to know whether that is normal. Anthropic's article "Building multi-agent systems: When and how to use them," dated January 23, 2026, says it typically is. A multi-agent system, meaning several LLM instances with separate conversation contexts coordinated through code, typically consumes 3 to 10 times more tokens than a single-agent approach for an equivalent task.

Anthropic gives three causes. Every agent needs its own context. The agents have to exchange messages to coordinate. Results have to be summarized each time they pass from one agent to another. Because of this overhead, the article recommends reserving multi-agent designs for cases whose clear benefits justify the extra cost.